Priya is building a support tool in TypeScript. One screen sends Claude a single fixed question, and another feeds in messages as a customer keeps typing. She wonders whether she needs two different entry points.

She needs only one. In the TypeScript Agent SDK (`@anthropic-ai/claude-agent-sdk`), the `query()` function takes one object with two fields. The `prompt` field accepts either a plain `string` or an `AsyncIterable<SDKUserMessage>`, which is the form for streaming mode. The `options` field is an optional configuration object of type `Options`.

```typescript
function query({
  prompt,
  options
}: {
  prompt: string | AsyncIterable<SDKUserMessage>;
  options?: Options;
}): Query;
```

For the fixed question Priya passes a string. For the live conversation she passes an async iterable that yields `SDKUserMessage` values. She can leave `options` out on either screen when she has nothing to configure.